Amara, a freelance web developer, is tired of approving command after command in Claude Code. A friend told her to launch it with `--dangerously-skip-permissions` on her everyday machine and forget about prompts.

That flag starts `bypassPermissions` mode, where most tool calls run unreviewed, so prompt injection or unintended actions can go unchecked. The mode should only be used in isolated containers, VMs, or dev containers without internet access.

Auto mode is the better match for what Amara wants. It gives background safety checks with far fewer permission prompts, because a classifier model reviews actions instead of her. With Claude Code v2.1.283 or later, auto mode is the built-in starting permission mode for interactive terminal and VS Code sessions. On earlier versions it's the built-in starting mode only on Pro, Max, Ultra, and Team plans. In the CLI, Shift+Tab switches permission modes.